A team upgrading a Claude API integration to API version `2026-10-21` may find that enum types with just one member no longer exist in its SDK. This happens in C#, Go, Java, PHP, and Ruby, and one `ant` CLI flag is touched as well. Each missing type belonged to a required field with a single possible value, and such a field is now a constant. Request and response JSON is identical to before. The migration entry is called "One-value enums are constants".